**No error after compaction, but the tool I added mid-chat is no longer applied. What did I miss?**

Check the compaction block for a `tool_changes` field. When it's missing, the Claude API accepts the block but applies nothing, and you have to state the changes again. Tool changes made in mid-conversation `role: "system"` messages carry through compaction (beta, `compact-2026-09-04`) when you do three things:

1. Send the `inline-tools-2026-09-15` beta header on the compaction request, so the returned block records the changes in `tool_changes`.
2. Send the block back unmodified.
3. Include that same header on every request that contains the block.

With those in place, the API applies the recorded changes on each request that includes the block.